Tired of nudging the spending ceiling upward, an engineer porting a weather-station dashboard to a new framework wants the ceiling gone for the rest of the job.

Claude Managed Agents (beta header `managed-agents-2026-04-01`) allows that. The ceiling is the session budget, a hard spend cap, and setting `budget` to `null` removes it entirely:

```bash
curl -X POST https://api.anthropic.com/v1/sessions/$SESSION_ID \
  -H "Content-Type: application/json" \
  -H "x-api-key: $ANTHROPIC_API_KEY" \
  -H "anthropic-version: 2026-10-21" \
  -H "anthropic-beta: managed-agents-2026-04-01" \
  -d '{ "budget": null }'
```

The step cannot be undone. Once removed, a budget can never be added back to that session. An engineer who may want a limit later should raise the cap instead, by posting a body such as `{ "budget": { "type": "limit", "max_list_cost": { "amount": "4000", "currency": "USD" } } }` to the same URL. That `amount` is in cents ($40.00) and must exceed the list cost already consumed.